A game studio's backend generates character dialogue with Claude Opus 4.8. A new engineer wants a quick test showing whether calls reach the prioritized capacity the studio contracted earlier, called Priority Tier. That legacy tier needs an existing commitment, since new ones are no longer sold.

In the Claude API's Python SDK, the test sets `service_tier` on a Messages API call and prints the tier from the response:

```python
client = anthropic.Anthropic()

message = client.messages.create(
    model="claude-opus-4-8",
    max_tokens=1024,
    messages=[{"role": "user", "content": "Hello, Claude!"}],
    service_tier="auto",
)
print(message.usage.service_tier)
```

The value `"auto"`, also the default, uses Priority Tier when available and falls back to standard. The parameter only states which tiers are allowed, while `message.usage.service_tier` reports the one assigned. Seeing `priority` printed confirms that the call was assigned to Priority Tier.